"Write a donor thank-you letter," types Kwame, who handles fundraising for a small animal shelter. The AI model returns something polite and generic that he would have to rewrite from scratch.

What's missing is information that only Kwame holds. Claude Academy's AI Capabilities and Limitations course treats context as leverage: a model attends only to what is in its context window, its fixed-size workspace, so it can't draw on material it was never given. Supplying a style guide, a past example of good work, or constraints specific to a role or audience can take the same task from a mediocre first draft to something useful. Kwame starts a fresh conversation and leads with last year's best letter, the shelter's tone guidelines, and a note that most donors are longtime local supporters. Then he makes the same request.